Any credential placed in a shared Claude Code self-hosted runner image is available to every session that image runs, no matter who started the session. Long-lived or broadly scoped push credentials therefore don't belong there. The alternative is a short-lived token with the least scope, issued by your own token service according to who created the session, and used in an ephemeral per-session container (`--capacity 1` is required). Your wrapper script obtains it by exchanging the session JWT; if you run a self-hosted Agent Proxy, that exchange needs a directly registering runner. Self-hosted environments are a public beta for Team and Enterprise plans.